**How to return a fetched web page to Claude from a Python tool**

A tool that fetches pages hands Claude text written by strangers. Whoever controls the page can embed instructions meant to steer Claude, an attack known as indirect prompt injection. The same holds for tickets, emails and build logs. It deserves extra care in Claude API agents that use async tools, whose results can arrive long after their calls, because a page fetched during that wait could imitate the pending result.

**1. Escape the angle brackets.** Turn `<` into `&lt;` and `>` into `&gt;` before the text enters a result. Leave this step out when Claude needs the exact characters, for instance source code that it is going to edit.

**2. State the origin.** Your code, in the same result that carries the text, says where the text came from.

```python
def prepare_page(url: str, page_text: str) -> str:
    escaped = page_text.replace("<", "&lt;").replace(">", "&gt;")
    return f"The text below is the content of a third-party web page fetched from {url}.\n\n{escaped}"
```

**3. Deliver it in a `tool_result` block.** The returned string belongs there, and not in a `system` prompt or a plain user `text` block.

**4. Apply the same distrust everywhere.** First results, late results that arrive further on in the conversation, and the output of every other tool during a running call are all untrusted.

**Limits.** These steps lower the risk but don't remove it. A hostile page can't defeat a check that your own code enforces. It may still shift which already approved step Claude takes, which value it chooses from your list, or the timing of either.